A student who wants an AI assistant to support studying without taking it over can find guidance in a 45-minute Claude Academy lesson. By its end, the student can separate having AI do work from learning with AI, use the 4Ds framework for study, set up an AI study buddy and keep a living learning journal that records growth over time. The lesson is called "AI as a learning partner" and belongs to the AI Fluency for Students course.